Recording the status code next to the message text helps when diagnosing failures from a `limited` Claude Managed Agents cloud sandbox (beta header `managed-agents-2026-04-01`), since one message serves two groups of calls. A vault or vault credential create or update request fails with 403. Restricted calls in the 400 group that have no more specific message fail with 400. In both groups, the Claude API's text starts with `Requests sent from a sandbox with restricted network access are not allowed to use this endpoint.`